**What did the customer itself, William Grant & Sons, say about working with IFS Nexus Black?**

The comment came from Badri Narasimhan, Chief Technology & Business Growth Officer for William Grant & Sons, the maker of Grant's whisky and Hendrick's gin. Anthropic's customer story quotes Narasimhan as saying: "IFS Nexus Black understood our industry—they weren't trying to apply something generic." Narasimhan went on to describe the work this way: "It's been innovation that's practical, fast, and connected to results, not theory." William Grant & Sons uses Resolve, IFS Nexus Black's AI assistant built on Claude, at its distillery on Scotland's west coast.